An accounting software vendor keeps a catalog of how Claude is configured in each Slack channel. Staff mention that they adjusted one channel's own setup in claude.ai, but the catalog script never finds it, and a direct request comes back as not found.

The script is working correctly. Claude Tag manages certain Bundles for itself, where a Bundle is a set of instructions, repositories, plugins, credentials, and domain entries. A channel's own Bundle is one example: Claude Tag creates it for the channel, and people change it in claude.ai.

The Claude Tag API, a beta open to Claude Enterprise organizations only, leaves these managed Bundles out of its lists and returns `404` for requests about them. A `404` here therefore doesn't prove that the Bundle was deleted. The catalog should note that it omits managed Bundles, and edits to them go through claude.ai.